**Video element or canvas: starting a screen share in Zoom's web SDK**

Screen sharing in the Zoom Video SDK for Web starts with either a video element or a canvas, and the app asks the stream which one to use. A canvas goes to `stream.startShareScreen()` as it is, while a video element is cast to `HTMLCanvasElement` through `unknown`. In the video-sdk/web skill of the Zoom plugin (Anthropic's knowledge-work-plugins repository), the video element is chosen when `stream.isStartShareScreenWithVideoElement()` is true and the canvas when it is not.

```javascript
if (stream.isStartShareScreenWithVideoElement()) {
  await stream.startShareScreen(video as unknown as HTMLCanvasElement);
} else {
  await stream.startShareScreen(canvas);
}
```